**Why do I keep seeing different words-per-token figures for Claude?**

*One colleague says a million tokens is 750k words, another swears it's 555k. Who's right?*

Each is right about a different set of models, because the tokenizer (the component that splits text into tokens) changed. The current tokenizer arrived with Claude Opus 4.7, and on it 1M tokens holds roughly 555k words, or about 2.5M Unicode characters. Models that came before it fit about 750k words into 1M tokens. For Claude Opus 5.5 and its 1M-token context window, plan with 555k.

You may also meet a third estimate: 200k tokens is roughly 150k words. That ratio matches the 750k figure, not the 555k one. All of these numbers are approximations.